The connector options table comes from Step 12 of the `onboarding` skill in the Claude for Manufacturing plugin. Its columns are System, What exists, Route and Next step. It has one row for each system the plant named that is not among the four supported connectors: Microsoft 365, Oracle NetSuite, Infor M3 and Autodesk Fusion. If the user names a system the plugin has never heard of, the skill tells Claude to accept it, record it, run it on exports and give it a Step 12 row, and never to steer the user toward one of the four.